An engineering manager, Beatriz, has two questions about a planned Claude Code plugin. Is there a real hosted service her team could connect to, and could the team host its own tools the same way later?

Both are uses of an SSE (Server-Sent Events) Model Context Protocol (MCP) server, a hosted server reached over HTTP that streams events. The plugin-dev mcp-integration reference, `server-types.md`, lists GitHub at `https://mcp.github.com/sse` as an official service, alongside other hosted MCP servers. In the SSE configuration shape, it would look like this:

```json
{
  "hosted-service": {
    "type": "sse",
    "url": "https://mcp.github.com/sse"
  }
}
```

For her second question, the same reference says developers can deploy their own MCP server and expose it via HTTPS plus SSE.